`anthropic-version`, `anthropic-beta` and `anthropic-workspace-id` are the headers listed for the Claude API's beta Delete a Memory endpoint, which removes a memory from a memory store. All three are optional. `anthropic-version` takes a string, `anthropic-beta` takes an array of `AnthropicBeta` values, and `anthropic-workspace-id` takes a string. They accompany a request to `DELETE /v1/memory_stores/{memory_store_id}/memories/{memory_id}`.